Halfway through a long refactor, the coding agent behind a fintech startup's internal tools sometimes reaches a design choice where a second opinion would help. The developer's current fix is to end the turn, paste the problem into a separate model call, and send the answer back as a new user message.

Claude Managed Agents can give the session an advisor that it consults in the middle of a turn, which is the need this relay was built to cover. The setting is `advisor: {type: "enabled", model}`, placed inside the `multiagent` configuration on the agent, the persisted config that sessions reference:

```
multiagent: {
  type: "multiagent_20261001",
  advisor: {type: "enabled", model: "<advisor model ID>"}
}
```

For an existing agent, apply the change with `POST /v1/agents/{id}`, or edit the agent's file and re-run if it is managed with `ant apply`. Sessions already running keep their pinned version.